Fireflies is a connector listed in the Claude marketplace. Once it is added, Claude can search a user's Fireflies meetings, summarize them and act on them. The connector also lets Claude send Fred, the Fireflies AI assistant, to work across every call, so a request is not limited to one meeting at a time.